An IT administrator at a university research lab supports a mixed set of machines. Two postdocs use Apple laptops, the graduate students mostly run Linux workstations, and the lab manager has a Windows PC. Before recommending an AI coding tool to the whole group, she wants to be sure nobody is left out because of an operating system. Claude Code, Anthropic's coding tool, works on macOS, Linux, and Windows, which covers all three kinds of machine in the lab. Anthropic also publishes full system requirements, which she can check against the lab's hardware. Each person then downloads Claude Code and signs in with a Claude Pro, Max, Ultra, Team, or Enterprise plan, or with a Claude Console account.